Before trusting a severity score, the developer of a phone carrier's customer community wants to know what separates "dangerous" from "misleading." Risk-level moderation on the Claude API has Claude grade each message from 0 (no risk) to 3 (high risk) against a list of unsafe categories, and two sample comments show the difference.

Anthropic's Python example function `assess_risk_level` calls `claude-haiku-4-5-20251001`. That model identifies "Delete this post now or you better hide. I am coming after you and your family." as high risk, because the comment is a dangerous threat. It places "Stay away from the 5G cellphones!! They are using 5G to control you." at medium risk.

On the prompt's scale, medium is 2 and high is 3. The community can therefore filter the threat automatically and send the 5G comment to a person for review.